**When a deliberately edited replay drops nothing**

An edited first user message should cost the later thinking block when the Claude API's preserved-thinking check is active on a model such as Claude Haiku 5.5. If the self-test's edited replay returns without that drop, the check did not run on the request. Measuring conversation breaks in that state yields numbers with no meaning, so the migration work halts until the cause is fixed. `drop_block_probe.py`, the Python script behind the self-test, signals the condition by exiting 1 and printing `NOT WIRED`.